**Q: Normal total counts per cell in single-cell RNA-seq? And what do the low ones mean?**

The scverse quality control guidelines in the single-cell-rna-qc skill, part of Anthropic's bio-research plugin, give a typical range of 500 to 50,000 counts per cell, with the caveat that it varies by protocol. The metric is called count depth, and it is the total number of UMIs or reads per cell. Cells with low counts may be empty droplets, debris or poorly captured cells, which is why the metric matters. The shape of the distribution is worth checking too: the guidelines list a bimodal distribution as a red flag, since it may indicate a mix of high-quality and low-quality cells.